**When an MCP value cannot be converted for the Claude API**

Not everything a Model Context Protocol (MCP) server returns can be expressed in a format the Claude API supports. Audio content is one example, and a value with an unsupported MIME type is another. If you pass such a value to one of the MCP conversion helpers in the Anthropic Python SDK (the functions in `anthropic.lib.tools.mcp`, installed with `pip install anthropic[mcp]` for Python 3.10+), the conversion fails with an exception. Its name is `UnsupportedMCPValueError`, and it is the one to handle around those conversion calls.